**Q:** Our team calls Claude through Google Cloud, and a second project is built on Managed Agents. Can both get server-side fallback, and is it generally available?

**A:** Only the first can, and the feature is still in beta. Server-side fallback, which has the API retry a refused request on another model and return one response, works on select models through the Messages API on two platforms: the Claude API and Claude Models on Google Cloud (Anthropic managed). Each request needs a beta, such as `server-side-fallback-2026-07-01`.

Managed Agents doesn't offer it, so that project has to handle the refused turn as Anthropic's refusals and fallback guidance describes. For a model or platform outside the availability list, use client-side fallback, where the SDK does the retry.